**Q: I use Claude Design by itself and like it that way. My understanding is that the standalone version survived when Design moved into chats. Is that correct?**

That's correct. On September 16, 2026, Anthropic announced that Claude Design, its product for visual work, now worked inside Claude conversations as well. The same announcement addressed standalone users directly: "If you use Claude Design on its own, it keeps working as before." Working inside conversations was an addition, made as part of the merger of Claude Cowork and chat into one Claude. Anthropic listed Claude Design, along with the new Claude Docs and Claude Slides, as in beta on paid plans at that time, with Enterprise admins choosing when to turn them on.